**I found an AWS folder for the Claude apps gateway in the claude-code repo. Can I treat it as an officially supported production setup and just run it?**

No. The `examples/gateway/aws` directory of the anthropics/claude-code GitHub repository holds reference deployment artifacts for running Claude apps gateway on AWS, with Amazon Bedrock as the upstream that the gateway connects to. Its README is explicit about their status: "These files are provided as a working example rather than a supported production deployment. Adapt them to your own environment." Use the files as a starting point that shows one working arrangement on AWS, and expect to change them to fit your own environment.